A CRM assistant on Claude Mythos 5.2 has a contact-search tool whose schema is regenerated whenever an admin adds a custom field. The name stays the same, yet open conversations start losing reasoning after each change.

Preserved thinking on the Claude API ties every `thinking` block to the tools sent before it, and rebuilding a same-name tool's description or schema counts as an edit. An append-only form, one that leaves sent content untouched, exists only under the `inline-tools-2026-09-15` beta. There, a `tool_addition` carries the new definition.

Without that beta the developer has two choices. One is to keep the first-sent bytes of the tool for the life of the conversation and accept that the definition is stale, so open chats do not see the new field. The other is to offer the changed text under a new tool name.